**Troubleshooting: the response stopped early and there is no resumption token**

*What you see.* An application expects Resumable Messages, the Claude API beta that finishes a long turn in later requests, to return a resumption token. The response ended without one, so there is nothing to resume from.

*Check whether the request turned the feature on.* Without the SDK's automatic resuming, a request needs both the beta header `resumption-2026-10-08` and a `resumption` parameter of type `enabled`. In the Anthropic Python SDK, the opening request looks like this:

```python
client = anthropic.Anthropic()

with client.beta.messages.stream(
    model="claude-opus-5-6",
    max_tokens=32768,
    messages=[{"role": "user", "content": "Write a complete manual for our inventory system."}],
    resumption={"type": "enabled"},
    betas=["resumption-2026-10-08"],
) as stream:
    response = stream.get_final_message()

print(response.stop_details)
```

*Check the platform and the route.* The beta is offered on the Claude API, Claude Platform on AWS, Claude Models on Google Cloud (Anthropic managed and Google managed), Microsoft Foundry and Amazon Bedrock. It isn't available in AWS GovCloud on Bedrock. On Amazon Bedrock (bedrock-runtime), InvokeModel is the only supported route, and Converse is not supported.

*Check the length of the response.* The feature is meant for long responses, and a short one might not receive a token even when the request is set up correctly. A test prompt that produces little output is therefore a weak test of the setup.

*Check that the workload matches the feature.* Resumable Messages fit a turn that needs more output than one request allows, a turn that needs more time than one request allows, and long responses that break off in the middle of a sentence or a tool call.